An integration engineer is filling in a request template in her company's internal HTTP tool. The form asks which headers the call accepts and which are mandatory. The call fetches one repository, file or memory store attached to an agent session.

That call is Get Session Resource in the Claude API's Managed Agents beta (`GET /v1/sessions/{session_id}/resources/{resource_id}`). It lists three headers, each marked optional:

- `anthropic-version`, a string
- `anthropic-beta`, an array of `AnthropicBeta` values
- `anthropic-workspace-id`, a string

She enters all three as optional fields and gives `anthropic-beta` an array type. Although they are optional, the example requests all send `anthropic-version: 2026-10-21` and `anthropic-beta: managed-agents-2026-04-01`, and the Claude Platform on AWS example sends `anthropic-workspace-id` as well. She uses the first two values as defaults in her template.